**My API provider doesn't do server-side fallbacks. Am I stuck building fallback logic myself in C#?**

The package has something for exactly this case. Version 0.9.0 (2026-06-09) of the Anthropic C# SDK's Anthropic.Bedrock package added a client-side fallbacks middleware for API providers that do not support server-side fallbacks. The difference is where the work happens: a server-side fallback is handled by the provider, while the middleware runs in your client. Release 0.9.0 introduced both sides, since it also added support for server-side fallbacks on refusal together with the models claude-mythos-5 and claude-fable-5. Make sure your project uses Anthropic.Bedrock 0.9.0 or later to have the middleware.